**Q: I keep my books in QuickBooks Online and I use Claude. Is there a way to connect the two?**

Yes. The Intuit QuickBooks Plugin is listed in the Claude marketplace on claude.com, and it brings everyday QuickBooks Online bookkeeping and accounting work into Claude. Its listing sums up the plugin in one line: "Categorize bank transactions, reconcile accounts, send invoices, and run reports with QuickBooks in Claude." Those four jobs, categorizing bank transactions, reconciling accounts, sending invoices and running reports, can be done from within Claude. The marketplace page for Intuit QuickBooks carries an "Add to Claude" link.